**Q: Where do I actually get `customer-bucket-setup-gcs.tf`? The Admin API registration response had no Terraform in it.**

It comes from the Claude Console, even when you registered the Google Cloud bucket through the Admin API. For customer-owned storage in Enterprise Frontier Safeguards (beta), follow these steps:

1. Open the Data retention page (https://platform.claude.com/data-controls/retention) and select **Organization** at the top. Check that you're in the Anthropic organization that registered the bucket.
2. Beside the registered bucket, click **Finish setup**.
3. Select **Terraform** and enter your Google Cloud project's ID.
4. Download `customer-bucket-setup-gcs.tf` to an empty folder.

The same dialog shows the two `terraform` commands filled in with your own values. Run them from that folder, after signing in with `gcloud` and enabling the Cloud Storage, Cloud KMS and IAM services.